**The rescue run in a Claude fallback and its price**

A rescue is the re-run that the Claude Messages API performs on a fallback model after Claude Fable 5.2 declines a request sent with the beta `fallbacks` parameter. It is charged at the fallback model's own rates. With `"fallbacks": [{"model": "claude-opus-4-8"}]`, for example, Claude Opus 4.8 pricing applies to the rescue. If the decline came mid-stream, that declined run is billed at normal rates. A decline that occurs before any output is covered separately, on Anthropic's page "How refusals are billed".